`docker compose up -d` runs twice against the new project in a no-gap change to a Claude Enterprise MCP tunnel, where a second Docker Compose project (named in `NEW`) starts before the first stops. The first run names `mcp-proxy` and starts the proxy alone. The second names no service and starts the tunnel client.

```bash
docker compose -p "$NEW" up -d mcp-proxy && sleep 5 && docker compose -p "$NEW" logs mcp-proxy
docker compose -p "${NEW:?}" up -d && sleep 5 && docker compose -p "$NEW" logs tunnel-client
```

Run the second line only after the proxy log shows `mcp-proxy listening`. Move past it only with `relay authenticated` present and `at capacity` absent.